**Projects in Claude Cowork**

A project in Claude Cowork is a workspace tied to a specific stream of work, such as a customer, a recurring deliverable or a launch. It differs in subject from global instructions, the standing brief that applies to every Cowork session. Global instructions cover the user, while a project covers what the user is working on.